Every pass of a measured Claude API latency search includes the baseline (the current setup), interleaved with the other configurations over the same eval tasks. A lever's timing is expressed against that pass's own baseline, not against a baseline from another pass. The figure is written as a ratio with its interval, and quality and cost per task are listed after it. In the options table, which has one row per lever looked at, this sequence is the Result entry.